"Spindle noise reported. Could not reproduce. Monitored." appearing on five machines of three makes on one day is a default phrase from the maintenance system (the CMMS), not five observations. Catching such templates means grouping close-out notes by their exact wording and counting the makes and models in each group, reading the model from the asset name, and disclosing that, when no model column exists. Doing this in code and printing the result keeps the cited notes the same across runs on the same data. The procedure belongs to the breakdown-diagnosis skill in Anthropic's Claude for Manufacturing plugin.